**Matching a time window to the sort key**

Filtering by one timestamp while sorting by the other is not allowed in an org-wide chat listing, one that omits `user_ids[]`, on the Claude API's compliance endpoint `GET /v1/compliance/apps/chats`. A window on creation time goes with creation-time sorting, and a window on update time goes with update-time sorting. In parameter terms, `created_at.*` filters pair with `order_by=created_at`, while `updated_at.*` filters pair with `order_by=updated_at`.